**Q: Does launch-your-agent come with ready-made payload shapes for mocked connectors, or do I write my own from scratch?**

It ships templates. The mock-connectors reference in Anthropic's launch-your-agent skill for Claude Managed Agents gives JSON schemas for `slack.post_message`, `email.create_draft` / `email.send`, `issue.create` (Linear / Jira / GitHub Issues), `webhook.post` (the founder's own backend), `calendar.create_event`, `crm.create_note` and `broker.place_order`.

Each schema can serve as the payload shape for the outbox mock, where would-be actions are written to JSON files, as the `input_schema` of a mocked custom tool, or as both. They are trimmed to the fields that matter and are meant to be extended to fit the founder's real system.